Pregnancy and significant non-compliance with the study intervention head a sample list of grounds for an investigator to remove someone from a trial. Further grounds are disease progression that requires stopping the intervention, a new or previously unrecognized exclusion criterion, inability to receive the intervention for a specified number of days or weeks, and any adverse event, laboratory abnormality or other condition under which continuing is not in the participant's best interest. The list is customizable example text from Section 7.2 of the NIH/FDA protocol template in Anthropic's anthropics/healthcare repository, used by the clinical-trial-protocol skill.